**I was going to change the API version to 2026-10-21 in one shared config for our whole Bedrock app. Part of it still calls a Claude model from before 4.7. Any catch?**

Yes, a single shared value won't suit both parts. When Claude API version `2026-10-21` was released, Amazon Bedrock made it available for Claude 4.7 and later models. For earlier Claude models on Bedrock, the guidance is to keep the API version that you use today.

Split the setting by model. Calls to Claude 4.7 or later can move to `2026-10-21`, in line with Anthropic's recommendation to use the latest version whenever possible. Calls to your pre-4.7 model stay on their current version.